Priya is building the staff side of a support tool for a car rental company, and her agents need permission to view a customer's browser for the case they have open. The customer support co-browsing use case in the partner-built Zoom plugin (anthropics/knowledge-work-plugins) has the agent portal request a Zoom Cobrowse token from the app's own `/cobrowse-token` endpoint, the same endpoint the customer page uses. The `role` value tells the two apart: 1 is a customer and 2 is an agent. The POST body also carries a `userId`, the agent's `userName` and the `caseId`:

```javascript
const response = await fetch("/cobrowse-token", {
  method: "POST",
  headers: { "Content-Type": "application/json" },
  body: JSON.stringify({
    role: 2,
    userId: "agent_" + Date.now(),
    userName: getAgentName(),
    caseId: caseId
  })
});

const { token } = await response.json();
```

The server answers with JSON containing `token`, a signed JWT for the agent.